**Changing what a Claude Code alias points to**

Two different goals call for different Claude Code environment variables. If you want to decide which model a new session begins on, set `ANTHROPIC_DEFAULT_MODEL`. If you want to change which model a short alias stands for, use the variable named after that alias: `opus` follows `ANTHROPIC_DEFAULT_OPUS_MODEL`, `sonnet` follows `ANTHROPIC_DEFAULT_SONNET_MODEL`, `haiku` follows `ANTHROPIC_DEFAULT_HAIKU_MODEL`, and `fable` follows `ANTHROPIC_DEFAULT_FABLE_MODEL`. These four alias variables require either a full model name or whatever equivalent identifier your API provider uses.